Reviewing a colleague's draft for their fork of Claude for Financial Advisors, Amara notices a paragraph inside a `SKILL.md` explaining how one particular vendor's system behaves. It reads well, and she wonders whether to leave it there.

By Anthropic's contributing guide, it has to move. Skills (the plugin's workflows) and agents (its single-job helpers) state connector behaviour generically and never describe any one provider's. A connector is the link to a third-party system, and what is particular to one such system changes when that system does.

Amara's fix is to keep the skill's wording general and put the vendor-specific paragraph in the `providers/` folder, at `providers/<provider>/<job>.md`. It will still be used, since a provider's files are read whenever a skill reads that provider.